Claude Opus 5.5 can be reached on seven platforms. This legacy Opus model, still active, is offered on:

1. The Claude API
2. Amazon Bedrock
3. Amazon Bedrock (bedrock-runtime)
4. Claude Models on Google Cloud (Google managed)
5. Claude Models on Google Cloud (Anthropic managed)
6. Microsoft Foundry
7. Claude Platform on AWS

Amazon Bedrock appears twice in the list, and so does Claude Models on Google Cloud, because each comes as two separate options.